**Two back-end routes for unlinking a customer**

In Claude Platform OAuth Linked billing (beta), a connection is the record that ties a customer's Claude organization to their user profile in your organization. Unlinking ends connections, and a back end can do it in two ways.

The first is a revocation request to `auth.claude.com`. It uses your app's client authentication and needs no beta header. Sent with `connection_id`, it ends one connection; sent with `user_profile_id`, it ends every connection of your app on that profile.

The second is the Claude API's unlink endpoint, `POST /v1/user_profiles/{id}/unlink`, on `api.anthropic.com`. The caller is your operator service account, and the beta header `user-profiles-search-2026-08-30` is required. The body names your app's client ID in `oauth_app_id`. This route always covers every connection of your app on the profile, so it ends the same connections as a revocation with `user_profile_id`.

Here is the second route in cURL, with the operator service account's access token in `ANTHROPIC_AUTH_TOKEN`:

```bash
curl https://api.anthropic.com/v1/user_profiles/uprof_01HV9Z/unlink \
  -H "authorization: Bearer $ANTHROPIC_AUTH_TOKEN" \
  -H "anthropic-version: 2026-10-21" \
  -H "anthropic-beta: user-profiles-search-2026-08-30" \
  -H "content-type: application/json" \
  -d '{"oauth_app_id": "clid_01ABcDeFgHiJkLmNoPqRsTuV"}'
```

The response carries `revoked_connection_ids`. When no connection was active, that list is empty.

The two routes also meet in error recovery. If the unlink endpoint answers `503`, it might have ended only part of the connections. A revocation request for each `connection_id` that you stored before the failed call finishes the work at any time, and it leaves alone a connection that the customer has made since.